# How to identify the Entra policy blocking Claude's Microsoft 365 connector

These steps are for Microsoft Entra admins whose members use the connector with work or school accounts and are stopped by a Conditional Access policy.

## Locate the failed request

1. In the Microsoft Entra admin center, open **Sign-in logs** and select the **User sign-ins (non-interactive)** tab. The interactive tab holds the member's own sign-in, which usually shows as successful, so the block is rarely there.
2. Filter by the affected member. Blocked requests may be listed under **M365 MCP Server for Claude** or under **M365 MCP Client for Claude**, which makes an application filter less reliable. Avoid filtering by resource, because that hides some rows.
3. Open the failed entry and select its **Conditional Access** tab, which names the policy.

## Read the error code

| Code | Kind of policy | Next step |
|---|---|---|
| AADSTS70043 | Sign-in frequency | The recommended fix is excluding Anthropic's IP ranges from the policy. |
| AADSTS53003 | Set to block access | If it is location-based, the same exclusion is recommended. |
| AADSTS50076 | Multi-factor authentication required on a server-side request | Disconnect and reconnect Microsoft 365. If it recurs, consult the Microsoft 365 connector security guide. |
| AADSTS50158 | External security check, such as a third-party MFA provider or terms of use | The Conditional Access tab can show which policy required it. |
| AADSTS53000 | Compliant device required | The member reconnects from a device that meets the policy. |
| AADSTS530003 | Managed device required | The member reconnects from a device that meets the policy. |

The IP exclusion lifts the policy for all members' connector activity, not only for the person who reported the error, and it should not be used on device compliance policies.